Declaring `computer_20251124`, the earlier computer use tool, in a request to Claude Fable 5.2 produces a 400 error on every platform other than Amazon Bedrock. The remedy is a replacement: take `computer_20251124` out of the request's tools and declare the computer use toolset, `computer_toolset_20260801`, where it stood. This is one of four changes from Claude Fable 5.1 that can break existing code.